Every Monday, a sales operations specialist repeats the same analysis and then passes the results to the team's chat channel and to two executives by email. He wants to cut down the repetition without risking a message going out by accident.

Coefficient SuperAgent, a data agent in the Claude marketplace, covers both parts. It lets users run their team's Playbooks, which the listing describes as being for work you repeat. It also lets users share an answer or a chart in Slack or by email. Before anything is shared, Claude asks the user to confirm first. The specialist can run the team's Playbook, look over the result, and confirm the share to Slack or email when Claude asks.